**Q: I want a CI lint rule that fails on dead Claude Sonnet model IDs. What's the full list?**

Six Sonnet IDs are retired on the Claude API, Claude Platform on AWS, Microsoft Foundry and Claude Models on Google Cloud (Anthropic managed):

| Model | ID | Retired |
|---|---|---|
| Sonnet 4.5 | `claude-sonnet-4-5-20250929` | Nov 30, 2026 |
| Sonnet 4 | `claude-sonnet-4-20250514` | Jun 15, 2026 |
| Sonnet 3.7 | `claude-3-7-sonnet-20250219` | Feb 19, 2026 |
| Sonnet 3.5 | `claude-3-5-sonnet-20241022` | Oct 28, 2025 |
| Sonnet 3.5 | `claude-3-5-sonnet-20240620` | Oct 28, 2025 |
| Sonnet 3 | `claude-3-sonnet-20240229` | Jul 21, 2025 |

Scope the rule by platform. Amazon Bedrock and Google-managed Google Cloud set their own schedules, and Bedrock's `bedrock-runtime` still serves Claude Sonnet 4.5.